**Missing rows and wrong cells**

An agent for a running-events site gathers every trail race in a region, with distance, date and organizer. It fails in two ways: it skips races, or it fills a cell incorrectly. The developer wants a published test that penalizes both.

WideSearch does. The benchmark comes from Wong et al., "WideSearch: Benchmarking Agentic Broad Info-Seeking," 2025. It sets broad web-research tasks and grades a many-row table on completeness and accuracy. Anthropic's effort measurements in "Optimizing for cost and intelligence" used 200 problems with 3 runs per configuration, run August 1 to 2, 2026.

With Claude Fable 5, `medium` effort matched the default's accuracy at lower cost on WideSearch and three other benchmarks, while `low` gave up 1 to 3 points. The developer uses that as a starting point and grades real race tables on the same two criteria.